# Why Prompts for Claude Are Evaluated Rather Than Eyeballed

A developer building on the Claude API usually begins with a prompt that looks reasonable. Looking reasonable is weak evidence, however. Until a prompt has been tested objectively, nobody knows whether it works well. A prompt evaluation workflow, often shortened to "eval", addresses this by improving a prompt systematically, with measurement standing in for intuition.

A typical workflow consists of five steps:

1. **Draft a prompt.** Write the first version that you intend to improve.
2. **Create an eval dataset.** Collect sample inputs to test the prompt against.
3. **Feed the dataset through Claude.** Obtain a response for each input.
4. **Feed the responses through a grader.** A grader is the component that judges response quality and assigns a score.
5. **Change the prompt and repeat.** Revise the wording and run everything again.

The first draft has a specific role in this cycle. It is the baseline, the reference point against which later versions are tested and improved. It does not have to be polished, and a simple prompt that asks Claude to answer the user's question is enough to get started.

These five steps can be put together in many ways, and both open source and paid tools exist for the job. A developer who understands the underlying process does not depend on any one of them and can begin with a small setup, expanding it when the project calls for more.

The reason to accept the extra work is confidence. Without measurement, a rewritten prompt may simply be different from the old one. With a repeatable evaluation, prompt engineering stops being guesswork, and a developer can tell whether an edit made the prompt better.